Calendar invites from Yusuf, an independent IT consultant, usually carry a title and a time and no agenda. He asks what the record of a meeting will say when there is nothing written down to copy into it.

The log-call example of the crm-autopilot skill, in Anthropic's small-business plugin, has exactly this gap: the calendar event has no description. Claude still writes the HubSpot call activity and fills `hs_call_body`, the activity's text, with a placeholder: "Meeting held; notes to be added."

The placeholder is surfaced to the user so that they know to add detail. The closing report says:

> Call body is a placeholder — add your notes if you want them on the deal timeline.

If Yusuf wants the substance of the conversation to appear on the deal timeline, adding those notes is left to him.